If the API rejects your Claude Code requests while Opus 4.8 is the model, check whether fast mode, the high-speed configuration, is still on. That combination stopped working when Opus 4.8 fast mode was removed on November 30, 2026, following its deprecation on October 30, 2026. Running `/fast off` keeps you on Opus 4.8 at standard speed. If you would rather keep the extra speed, `/model claude-opus-5-5` moves the session to Opus 5.5, provided you have Claude Code v2.1.280 or newer.